**Q: What password or token protects the Prometheus endpoint on a self-hosted Claude Managed Agents server?**

None. The endpoint asks for no credential, so where it listens decides who can reach it. It's off by default, and the way you turn it on matters.

With this setting and no address, it listens on `localhost:9464`, which only the same machine can reach:

```
OTEL_METRICS_EXPORTER=prometheus
```

Turning it on through the server Helm chart gives a wider result: it listens on port 9464 of every server pod. Anything with a route to a pod's address can then reach the metrics, unless a NetworkPolicy blocks that traffic.